**Do I need to get ZDR terms before I can offer Claude models to my customers at all?**

**Answer:** No. You can offer any model with standard data retention without the ZDR terms.

The terms matter in a narrower case. On certain Claude models, you need them before you offer end customers zero data retention (ZDR) in promptable offerings. End customers are the people or companies that use Claude through your product or platform.

If you plan to offer ZDR, ask your Anthropic account team two things: whether this requirement applies to the models you offer, and by what date you must set up user profiles. A user profile is the Claude Platform record that lets Anthropic tell one customer's requests apart from others, and it is required for customers who get ZDR from you on those models.